While reviewing test transcripts, a QA analyst finds a claim where the insured driver was 0% at fault, yet the expected answer still takes off the deductible. She suspects a bug in the answer key of desk_agent, the auto claims eval in the anthropics/claude-cookbooks repository.

Step 9.6 of the fictional Acme Insurance desk settlement procedure explains it. The deductible is subtracted from the vehicle amount (the adjusted repair cost, or the total loss figure), and the result cannot go below zero, unless manual section 3.1 waives the deductible. The fault-based waiver needs two conditions together: the insured is 0% at fault, and the other carrier has accepted 100% liability. Zero fault alone is not enough. She should check the claim file for the other carrier's acceptance of full liability; if it is missing, this waiver does not apply.